**Getting a model suggestion from a refused Claude API request**

An application that wants a pointer to another model after a Claude API refusal can receive one only if its request set `fallbacks`. The suggestion carries no guarantee, since the suggested model might not accept the request as written. It appears in the refusal's `stop_details` as `recommended_model`, a field of the beta Messages API. Two more fields there depend on a beta: with one of the fallback credit betas, the refusal also has `fallback_credit_token` and `fallback_has_prefill_claim`. In Python, on the parsed JSON body:

```python
hint = message["stop_details"].get("recommended_model")
```